A product manager at a logistics startup scrolls through a new features page. Every item, major or minor, sits in the same rounded box with the same faint shadow, and soft color blends fill the background. It feels generic to him, and he wants words for the problem.

The frontend-design skill in anthropics/claude-plugins-official names it the "SaaS-card kit," one of five traits that it says AI-generated design clusters around. The kit has four parts:

- content chopped into identical rounded cards;
- one border-radius on everything regardless of hierarchy;
- the same soft grey shadow, `rgba(0,0,0,.1)`, under each card;
- gradient washes as decoration.

The skill treats the kit as legitimate for some briefs but as a default rather than a choice. If his brief asks for this look, Claude is told to follow it exactly. If the brief leaves the matter open, Claude should not fall back on it.